**Iterating on 30 cases out of 200**

Consider a Claude app's eval with 200 inputs, cut down to the 30 most discriminating ones to save money. Each round of prompt changes is scored on those 30 alone. All 200 are run exactly twice, first for the baseline and finally for the winner. Setting the winner's 30-case result against the baseline's 200-case result would mix two populations, so the valid check is the full-set confirmation: baseline and winner, both on all 200.